**Our PHP backend and a Python prototype both start Claude Managed Agents sessions. In one I see `mountPath`, in the other `mount_path`. Are those two separate settings, or is one of them a typo?**

Both names refer to the same setting: the parameter on a file resource that chooses where the file is placed in the session's sandbox. Claude Managed Agents (beta) spells it according to the SDK language:

- `mount_path` is the default spelling, used in Python.
- `mountPath` is the Java and PHP spelling.
- `MountPath` is the C# and Go spelling.

Whatever the casing, the parameter is optional and its value should be an absolute path. A value of `/data.csv` puts the file at `/mnt/session/uploads/data.csv`, and omitting it puts the file at `/mnt/session/uploads/<file_id>`.